**Quick one: full list of preserved thinking models on the Claude API?**

Nine models, across five families:

| Family | Versions |
| --- | --- |
| Claude Fable | 5.2, 5.1 |
| Claude Mythos | 5.2, 5.1 |
| Claude Opus | 5.6, 5.5 |
| Claude Sonnet | 5.6, 5.5 |
| Claude Haiku | 5.5 |

On these models, preserved thinking determines whether a thinking block sent back from an earlier turn can be used. The Claude API offers it for the same nine in the Messages API and in Managed Agents, so one list covers both. Other platforms can have shorter lists: Claude Platform on AWS, for example, lists seven models and omits the two Claude Mythos versions.